DoorDash told its staff that it was there to invest in them, and co-founder and CTO Andy Fang said this was the message that really landed. In Anthropic's Office Hours interview with Boris Cherny, he described the investment as token budgets and tools for people to play around, explore coding agents and get them to work well. Fang qualified the result: DoorDash was not "perfect by any means," but it was getting people to go along the curve.